Worried that a theater's stage-management agent might overwrite good cue notes, a developer set up an hourly job to copy the notes elsewhere. The job misses anything changed twice within the hour.

The notes live in a memory store, the beta Claude Managed Agents feature that keeps text documents, called memories, across sessions. The platform already records history for them: every change to a memory creates a memory version, and memory versions are immutable. Because a version exists for each change rather than for each hour, the two quick edits that the copy job misses each produce their own version. Together these versions give an audit trail of everything the agent writes and allow point-in-time recovery, so the stage manager's question about what the lighting notes said before last night's rehearsal has an answer.